**Q: Our customer already runs EFS under their own Anthropic organization, with buckets in their Google Cloud project. Since it's all their data, can the bucket for our platform live in that project too?**

No, have them use a separate project. For Enterprise Frontier Safeguards (EFS, in beta) on Claude Models on Google Cloud (Google managed), a project can hold EFS buckets for only one organization. A bucket that you set on the end customer's user profile counts as your platform's, even though the customer holds it.

The check looks back 33 days: if another organization has had EFS buckets in the project in that time, a separate project is needed. That organization might be the customer's own, as here, or another platform's.